A build engineer keeps adding registry addresses one at a time so that dependency installs work inside Claude's sandbox, and the list is getting tedious to maintain.

Claude Desktop on 3P (third-party deployments) offers a shortcut in `allowedEgressHosts`, the managed list of hosts that chats, tasks and Code's sandbox may reach. The special host value `$packageManagers` stands for GitHub plus common package sites, npm and PyPI among them:

```json
{"allowedEgressHosts": [{"host": "$packageManagers"}]}
```

He should weigh one consequence before adopting it. The group includes `github.com`, and the access is not limited to downloads. A command able to reach GitHub can also send data there, using any account. Since this entry leaves out `tools`, commands can reach these hosts, and with `surfaces` omitted it applies to both the `claude` and `code` parts of the app.